"Assessment on MCP concepts" is the quiz that ends the Claude Academy course "Model Context Protocol: Advanced Topics". MCP is short for Model Context Protocol. The quiz appears under the final heading of the outline, "Assessment and next steps", after the lessons on core MCP features and on transports and communication. The course also offers a completion badge, which is listed at the end of its outline.